The most common arithmetic mistake in hand-built quotes lies in setup amortization across quantity breaks, according to Anthropic's Claude for Manufacturing plugin, which adds that no error is easier to get right mechanically. The fix is to divide the one-time machine preparation cost afresh for every quantity the customer requested. Claude is given that instruction in the cost-buildup reference of the plugin's quote-build skill.